**Q: Exact syntax rules for `CLAUDE_ENV_FILE` lines so Claude Code passes them to PowerShell?**

Copying into PowerShell commands needs Claude Code v2.1.296 or later, and every line in that hook-written file must be blank, a `#` comment, or one assignment at the start of the line. The accepted forms are `export NAME=value`, `declare -x NAME=value`, and `NAME=value`. The value must be one Bash would use exactly as written, made of any mix of these parts:

- unquoted text using only letters, digits, and `_ @ % + = : , . / -`
- text in single quotes
- text in double quotes, where any `$`, backtick, or `"` is escaped with a backslash

```bash
export NODE_ENV=production
declare -x GREETING='hello team'
LABEL="costs \$5"
```

Sandboxed PowerShell commands get no variables, and on Windows a variable whose value contains `/` or `\` isn't passed.